A firm that wants the legacy-modernization steps from Anthropic's guide "The AI investment firm" already bundled together can find them in one place: Anthropic packages them as its code modernization plugin. For other ready-made plugins, the guide points to three further places to look, which are the plugin directory, the financial services marketplace, and the knowledge work marketplace.